Writing a typed wrapper for her company's admin tool, Amara assumed that asking for a skill's revisions would return a bare JSON array. Her parser fails on the first call because it finds an object at the top level.

The response of List Skill Versions, the Claude API beta endpoint `GET /v1/skills/{skill_id}/versions`, is an object with two top-level fields. The first, `data`, is an array of `BetaSkillVersion` objects, one for each version on the current page. The second, `next_page`, is either a string token for fetching the following page or `null` when nothing remains.

Amara's type therefore needs a list field named `data` and a nullable string named `next_page`. Her code iterates over `data` for the versions and keeps `next_page` to decide whether to request more.